**Q: No API key, no cloud account yet. Can I still exercise the commerce-agents agents somehow?**

Yes. Anthropic's commerce-agents repository includes `commerce_common.testing.FakeClient`, which lets you script the model. It works for either role, so you can drive the shopping agent or the merchant agent with no credentials at all. Since the model is scripted, this is not a live platform conversation. The repository's deployment guide advises running a live one on your chosen platform before relying on that platform.